Marta plays in a weekend chess club, and last Saturday she lost a game that she thought she was winning until late. She has the moves written down and wants to know the moment things slipped. Chess Analysis, a plugin listed in the Claude marketplace, is built for reviewing finished games like hers. She pastes the finished game into Claude, and Claude has Stockfish, a chess engine, check every move. Because each move gets checked, the review can show where the game turned, which is the question she came with. The plugin's listing puts its purpose in one line: "Paste a finished chess game and see where it turned." To get it, she uses the listing's Add to Claude link.